A manufacturing engineer watching an estimating model take shape sees a solid in the CAD document that has nothing to do with the part being quoted. He wonders whether it can simply be ignored while the build continues.

The rfq-to-quote skill in Claude for Manufacturing says it cannot. Step 7, the design step that builds an internal estimating model in a new Autodesk Fusion document, runs a document-integrity check before and after the CAD work. If foreign geometry appears in the Fusion document, step 7 fails for that line. The skill has Claude ask the user to restart Fusion, and it never builds on top of the foreign geometry.